**Hooks and MCP servers that run before a message is sent**

A trusted folder's hooks and MCP servers can run in Claude Desktop although no message has been sent. In third-party (3P) deployments, this follows from a change released on 2026-12-15 in v19.28495.1. Typing can be enough to get things going in a folder on the computer, because the release let a new Code session start during typing.